**What is the Pinterest Ads Optimizer - Automations.app plugin, and will it edit my campaigns?**

Pinterest Ads Optimizer - Automations.app is a plugin listed in the Claude marketplace on claude.com. It offers 12 Pinterest Ads skills, and its listing describes all of them as read-only, so making edits is outside what they are described as doing. The skills cover eight areas: campaign audits, creative, keywords, Shopping, Performance+, attribution, budget pacing and testing. Each skill handles a particular job. For example, pinterest-ads-campaign-audit audits campaign and ad group performance, and pinterest-ads-budget-pacing reviews pacing and proposes budget scenarios without changing spend.